A developer using the Claude API might be tempted to fill a large context window with everything at hand, since more room makes lengthy and complex prompts possible. Filling it has a cost: accuracy and recall decline as the number of tokens rises. Choosing what belongs in the prompt therefore matters as much as how many tokens fit. This decline in quality with growing token count is known as context rot.